A logistics company installed Claude once for its whole Slack Enterprise Grid organization instead of workspace by workspace. Marcus, who manages carrier relationships, works in a channel that a freight partner shared with the company and that none of the company's own workspaces hosts. His administrator has already turned Claude on for channels shared with other companies, yet his `@Claude` mentions get neither an answer nor a notice.

The channel is a Slack Connect channel, and this is one of the cases where Claude Tag stays silent even after it has been turned on for Slack Connect. Two conditions combine to cause it: Claude is installed for the entire Enterprise Grid organization rather than per workspace, and none of the company's own workspaces hosts the channel. When both hold, Claude Tag doesn't answer and posts nothing, so the administrator checks the install type and the hosting workspace.